**Replaying finished transcripts in an eval harness**

Our harness resends logged Claude Messages API conversations with one extra question. Some logs come from an agent that used async tools, but every job in them completed long ago. Is the wait tool still needed?

**Answer:** Yes. The rule looks at what `messages` contain, not at whether anything is still running. If the history holds a running result (a `tool_result` with `status: "running"`) or a late result (a further result sent afterwards for the same call), the request must have an entry for the wait tool, even after every call has ended:

```json
{ "type": "wait_20261101", "name": "wait" }
```

Replay those logs on Claude Opus 4.8 or a newer model. On an older one, these requests return a 400 error.